An MCP entry with `"type": "sdk"` stands for an in-process MCP (Model Context Protocol) server. Claude Code 2.1.274, released September 17, 2026, changed how such entries are treated in `.mcp.json`, settings, plugins and agent files: they began to be skipped, and a warning was shown. The reason given was that only an SDK host application can register in-process servers.